**Anthropic git proxy: github.com only**

The Anthropic git proxy lets Anthropic serve git for sessions on a Claude Code self-hosted runner, and it is limited to github.com. Anthropic serves a session only when every one of its repositories is on github.com. GitHub Enterprise Server isn't supported yet. If a runner has the proxy on and a session includes a repository on any other git host, that session fails to start. The limit applies in self-hosted environments, currently a public beta on Team and Enterprise plans.